The checker for a parking garage's monthly-pass applications has swollen to many hundreds of lines, full of plate formats and rate tiers. Its maintainer hesitates over each new rule, fearing that the assistant on `claude-haiku-5-5` will have to read the whole program whenever an application arrives.

Bundled as a script in an Agent Skill, the program's length stays out of the picture. Agent Skills are directories of instructions, code and reference files on Claude's virtual machine. When the instructions in `SKILL.md` mention a script such as `validate_form.py`, Claude executes it through bash, and its source code never enters the context window. What comes back is the output alone: "Validation passed", or a specific error message. Only that output consumes tokens, so the maintainer's attention belongs on what the script prints. With the Messages API, the request must include the code execution tool, whose container the Skill runs in.